**Q: I'm new to this. Is using the Claude Security product the only way for a company to get Claude's security capabilities?**

No, Anthropic described three paths in its Claude Security public beta announcement. The first is direct use of Claude Security, the product that scans code for vulnerabilities with Claude Opus 4.7. The second is having the capabilities embedded in a security platform the organization trusts, from technology partners such as Microsoft Security, Palo Alto Networks or SentinelOne. The third is a rollout guided by a services team, from partners such as Accenture, Deloitte or PwC. Anthropic said organizations can adopt the capabilities through whichever path fits how they already operate.